Streaming and non-streaming calls in the Anthropic Java SDK don't treat a Messages request without messages alike. `createStreaming()` throws an exception for such a request, whereas `create()` gets an error back from the Claude API. A request of this kind is produced deliberately, by calling `.messages(JsonMissing.of())` on the `MessageCreateParams` builder, where `JsonMissing.of()` is the marker for forcibly omitting a required body parameter.

```java
import com.anthropic.core.JsonMissing;

MessageCreateParams noMessages = MessageCreateParams.builder()
    .model(Model.CLAUDE_OPUS_5_6)
    .maxTokens(1024L)
    .messages(JsonMissing.of())
    .build();
```